**Want to force `OTEL_LOG_RAW_API_BODIES` off org-wide in Claude Code. Prompt or no prompt?**

No prompt, provided you deliver a falsy value such as `0` or `false` in the `env` block of your server-managed settings, the configuration Team and Enterprise Owners set in the claude.ai admin console. Turning raw API body capture off is all such a value does, so Claude Code skips the security approval dialog.

`ENABLE_BETA_TRACING_DETAILED` follows the same rule: a falsy value only disables detailed tracing and applies silently. For both variables, a non-empty value that isn't falsy requires the user's approval in sessions where Claude Code asks for it.